Rosa writes the checkout and refund code for a travel booking site. The flaws that worry her are in how money moves, such as a refund slipping past its normal steps, and she wants the pull request reviewer to look for them.

These are business-logic problems, or domain-specific vulnerabilities. The documentation for the Claude Code Security Reviewer Action, a GitHub Action that uses Claude to review code changes, gives "Payment Processing" as its business-logic example of a custom category, an extra group of checks added to the default scan:

```
**Payment Processing:**
- Transaction replay vulnerabilities
- Currency conversion manipulation
- Refund process bypass
```

It lists transaction replay vulnerabilities, currency conversion manipulation and refund process bypass. Rosa saves the block in a text file and references the file through the `custom-security-scan-instructions` input in her workflow. The same HIGH/MEDIUM/LOW severity guidelines apply to it as to the default categories.